# Running the tests of Anthropic's macOS computer-use reference implementation

A developer who adapts the computer-use-best-practices code from anthropics/claude-quickstarts can run its tests with one command. This demo of Claude computer use runs locally on macOS without Docker, and its README gives a single instruction under the Tests heading: invoke pytest as a Python module.

```bash
python -m pytest
```